# Briefing: who decides what around the `matter-workspace` skill

The `matter-workspace` skill belongs to the corporate-legal plugin in Anthropic's claude-for-legal repository. It manages matter workspaces, the per-matter folders that keep one client's context separate from every other. The skill names four jobs that it does not do.

**Conflicts belong to the practitioner or firm.** The skill does not run a conflicts check. Its intake interview captures only what the user declares.

**Retention is out of scope.** Closing a matter archives the folder and deletes nothing. The skill enforces no retention policy.

**Output placement belongs to the substantive skill.** There is no auto-routing of outputs. The workspace skill reports which folder is active, while the skill doing the legal work chooses where to write and what to put there.

**Cross-matter access follows a flag.** The skill does not weigh whether reading across matters is appropriate. It reads `Cross-matter context:` in the practice-level CLAUDE.md and obeys. That flag is `off` by default, and in that state a skill working in one matter is instructed never to read files in any other matter's folder. Providing that confidentiality protection is the reason the setting exists.

What the skill does manage is the matter folders and the `Active matter:` line in the practice-level CLAUDE.md. A user who wants to detach from every matter and work at practice level runs:

```
/corporate-legal:matter-workspace none
```

The line is then set to `none — practice-level context only`, and Claude confirms this with the user.